**Recovering an idle Managed Agents session after a web tool config error**

*Q: Session is `idle` after `session.error`. A `web_search` setting went invalid. How do I unstick it?*

Claude Managed Agents does not retry after this error, which arises when a session first initializes `web_search` or `web_fetch` and finds that a previously accepted setting is no longer valid. Recovery takes three steps:

1. Correct the setting with a session tools update, meaning an update to this session that supplies the fixed `tools`.
2. Make the same correction on the agent, so that new sessions pick up the fix.
3. Send the session a new `user.message` to continue.

Step 1 repairs the stuck session and step 2 covers future ones. The `tools` you send are validated on update, and a rule violation returns a 400 `invalid_request_error`.